A refusal is possible, on one group of endpoints, when a client puts two credentials on the same Claude API request. The two in question are an API key and a customer's OAuth access token issued through Linked billing, part of the Claude Platform OAuth beta. Everywhere else the key wins: it authenticates the request, which then isn't confined to the customer that the token belongs to. The group of endpoints that can turn such a request away is the Models endpoints.